**Which Skill Fits? A Decision Guide for Contact Manager for GoHighLevel**

Contact Manager for GoHighLevel, a Claude plugin from MakeBox AI, splits its work into skills. This guide sorts four common situations by the skill that handles each.

**Is the question about who matches something?** Choose find-contacts. It looks through GoHighLevel contacts by name, phone, email, tag, city, source, owner or date, and it can also search the user's own fields. When the goal is a group instead of one person, it builds a segment and reports a count.

**Is the question about one known person?** Choose contact-card. It gathers everything about a single GoHighLevel contact on one page: details, tags, owner, notes, tasks, visits, deals and the last message. It can add a note too, once that has been approved.

**Does someone need to be saved as a new contact?** Choose add-contacts. It is meant for one new contact or a small pasted list, taken for example from a business card, an email or notes. Before adding anyone, it checks for people who already exist.

**Is the request not about contacts at all?** Turn to more-gohighlevel-tools. This skill reads or changes any part of GoHighLevel other than contacts, and it shows everything MakeBox can do there. Its description says to use it when no other installed skill fits, so the more specific skills are worth checking first.